Ines builds software for architecture studios and is listing what she'd like Claude to get from it: a way to run a floor-area calculation, reusable starting instructions for design reviews, written specifications, rendered previews, and drawing files that aren't plain text. She doubts one integration can carry such a mix.

An MCP (Model Context Protocol) server can expose three kinds of things to Claude: tools, prompts, and resources. Claude supports tool results that are text or image-based, and resources that are text or binary.

Her list maps onto these. The calculation becomes a tool with a text result, and a preview can come back as an image-based tool result. The review instructions become prompts. Specifications fit as text resources and drawing files as binary resources. She shouldn't plan on resource subscriptions, which Claude doesn't yet support.